Up to $25,000 in free usage credits per month, for two months, was what Anthropic offered organizations in an announcement dated October 21, 2026. The credits were for usage through December 31, 2026 and were subject to the full terms of the offer. They accompanied the public beta of the continuous-scanning version of Claude Security, released for Claude Enterprise customers.